# How to review a stack of branches with Claude Code

A stacked branch is one built on top of another unmerged branch, usually with a pull request for each layer. Claude Code 2.1.352, released December 17, 2026, added a way to review such a chain at once. Confirm your version first:

```
claude --version
```

**1. Look over the changes.** Run `/diff`. That release gave `/diff` a tab for each of the session's repositories, such as one brought in with `/add-dir`. It also made `/diff` work when the session was started in a folder holding several repositories.

**2. Review the stack.**

```
/code-review --stack
```

A single run covers the branch and the branches beneath it, and the findings come back grouped by branch.

**3. Post the findings.**

```
/code-review --stack --comment
```

Adding `--comment` sends each finding to the pull request of the branch it belongs to. A finding grouped under a lower branch therefore lands on that branch's pull request.

**4. Check whether findings are hidden.** Version 2.1.352 also changed what `/code-review` reports under three conditions that apply together: it runs in `claude -p` or VS Code, the model is Opus 5.5 or Fable, and effort is below max. In that case the review looks for missed bugs and hides minor findings. To see the hidden items, pass `--include-nits` or `--include-pre-existing`:

```
/code-review --include-nits
```